Enterprise Frontier Safeguards (EFS), a beta feature available on Claude Platform on AWS, is limited to eligible organizations. An organization that Anthropic has not yet approved has to apply for EFS before anything else. Approval covers the organization's internal use only. The one exception is a company that Anthropic approves to offer EFS to its customers.